**In-app Entra ID sign-in in Claude Code**

In-app Entra ID sign-in appears on the Enterprise Admin Console's **Connection** page as **Foundry** with **Interactive sign-in**. Claude Code reads the same fields as Claude Desktop and signs developers in with this method from version 2.1.345, unless the sign-in flow is `broker` and the admin hasn't allowed browser sign-in. On versions before 2.1.345, every developer needs their own Azure credentials. A Microsoft Foundry key is an alternative on those versions, but only if **Azure AI Foundry base URL** is empty.